**We run on Claude Platform on AWS. Do I cancel a batch with the usual api.anthropic.com call and a bearer token?**

The AWS version looks different. On Claude Platform on AWS, you cancel a Message Batch against a regional AWS host and sign the request with AWS SigV4, using your AWS credentials:

```bash
curl https://aws-external-anthropic.$AWS_REGION.api.aws/v1/messages/batches/$MESSAGE_BATCH_ID/cancel \
    -X POST \
    -H 'anthropic-version: 2026-10-21' \
    --aws-sigv4 "aws:amz:$AWS_REGION:aws-external-anthropic" \
    --user "$AWS_ACCESS_KEY_ID:$AWS_SECRET_ACCESS_KEY" \
    -H "x-amz-security-token: $AWS_SESSION_TOKEN" \
    -H "anthropic-workspace-id: $ANTHROPIC_AWS_WORKSPACE_ID"
```

The `--aws-sigv4` and `--user` options handle signing, the session token goes in `x-amz-security-token`, and your workspace ID goes in `anthropic-workspace-id`. The path after the host is the same `/v1/messages/batches/{message_batch_id}/cancel` used on the Claude API.